**What was that January 2027 note about plugins and content scans? I only skimmed the headline.**

It concerned plugins that are owned by a member and receive their updates by syncing from Git. On January 7, 2027, a change allowed those Git-synced updates to wait for their content scan. During the wait, the member kept the version of the plugin that they already had.

The scope was specific: the change covered member-owned plugins, and it covered updates that arrive through Git sync. It was also worded as something updates "can" do. As an example, a member whose plugin had a Git-synced update waiting for its scan stayed on the earlier version in the meantime.